**Migration note: from fallback credit tokens to resumption tokens**

*Audience:* a team whose refusal handler already retries on another model with a fallback credit token, and which now plans to enable Resumable Messages.

*What changes.* Imagine a supported model such as `claude-sonnet-5-6` producing half of a long report and then declining to go on. If the request enabled Resumable Messages, another model might be able to take over that turn. The resumption token takes the place of the fallback credit token, and the credit it gives is the same. Some refusals come without a resumption token. Starting such a turn again on another model gets no fallback credit.

*Which rules apply.* For requests with the feature on, its refusal rules cover `refusal` stops and requests that use server-side fallback. They override the general refusals and fallback rules wherever the two conflict.

*Where it can be enabled.* The feature is in beta and uses the header `resumption-2026-10-08`. Supported models are `claude-opus-4-8`, `claude-haiku-5-5`, `claude-sonnet-5`, `claude-sonnet-5-5`, `claude-sonnet-5-6`, `claude-opus-5`, `claude-opus-5-5`, `claude-opus-5-6`, `claude-mythos-5`, `claude-fable-5`, `claude-mythos-5-1`, `claude-fable-5-1`, `claude-mythos-5-2` and `claude-fable-5-2`.

Beta access spans Microsoft Foundry, Claude Models on Google Cloud (Google managed and Anthropic managed), Claude Platform on AWS, Amazon Bedrock and the Claude API. Services on Amazon Bedrock (bedrock-runtime) that call Converse have to move to InvokeModel first, since only InvokeModel supports it. Amazon Bedrock deployments in AWS GovCloud can't use the feature.